Right after her admin clicks the connect button, Wen, a backend developer at an architecture firm, notices two empty requests arrive at their endpoint. One succeeded and one was refused, and she asks whether the refusal is a fault.

It is the expected result. The Claude Tag console's connection check, which the code of the gateway sample (anthropics/claude-tag-wif-gateway-sample) calls the registration test, posts to the gateway address twice with an empty body:

- One request carries a token for a control agent in the customer's organization. It must get a 2xx response.
- The other carries a token whose subject names another organization. It must get 401 or 403.

Both probes must get the expected answer for the check to pass. In the sample, the readiness route at the root answers them, and a token for an agent in another organization matches no organization prefix and is rejected with 403.